A junior associate wants fewer skills active while he works, so he lists several to turn off. Some came from community registries through the hub, and one belongs to a first-party plugin.

The `disable` skill in legal-builder-hub, a plugin in Anthropic's claude-for-legal repository, treats these differently. Its first safety rule tells Claude to disable only community skills installed through this hub. To confirm that, Claude is instructed to consult the install log and the installed table in CLAUDE.md, the same check that uninstall uses. The second rule reads "Never disable a first-party plugin's skill," and calls such skills off-limits.

For the associate, this means `/disable` applies to the community skills that the hub's records show it installed. The first-party skill on his list falls outside what the command is allowed to touch, and so does any skill installed some other way.